The Skills setting presents a choice to admins of Claude Team and Enterprise organizations that have it turned off. Turning it on before November 30, 2026 keeps plugins working in Claude Desktop. Leaving it off blocks plugins, which stop working in Claude Cowork and the Code tab from that date. Organizations where Skills are already enabled don't need to act. The setting itself is renamed Plugins on November 30.